**We were nowhere near 600 requests a minute, yet the Compliance API answered 429 with `rate_limit_error`. Is the counter broken?**

Probably not. Look at `error.details.error_code` in the response body. If it reads `transcript_read_server_busy`, you received the "server busy reading large transcripts" response, which uses the same 429 status and `rate_limit_error` type as a true rate limit but comes from no request budget. Your organization did not exceed the shared limit of 600 requests per minute per parent organization, or any other budget. Only `GET /v1/compliance/apps/sessions/local/{session_id}/messages` returns it, for a page of a very large session. Wait the seconds in `retry-after` and resend the same request. A 429 without that code can come from the shared limit or from one of the additional limits that some endpoints carry.